Whether the complete code of a Progressive Web App (PWA) designed by Claude can be deployed depends on the user's plan in the case of one marketplace plugin. The listing phrases the condition as "On plans that include deployment," so deploying the code requires a plan with that feature. The plugin in question is Exotool, found in the Claude plugin marketplace at claude.com/marketplace/plugins/exotool.